**Describing one scenario to test a skill on**

To check how a skill handles a particular situation, write down a message as a real person would phrase it, then describe in plain language what a successful result would be. If the task depends on data, such as a customer CSV, attach those files; otherwise leave them out. Together, these pieces (prompt, expected output and optional input files) make up one test case for evaluating an Agent Skill.